**For test fixtures: what does the JSON for a Claude Tag Bundle's repositories look like, and do reads and updates need separate mocks?**

One shape covers both. Reading a Bundle's GitHub repositories through the Claude Tag API (beta, Claude Enterprise organizations only) returns an object like this:

```json
{
  "type": "bundle_repositories",
  "bundle_id": "capp_011CZkZjLP1cWxj5EtMmdgbq",
  "repositories": ["acme-labs/*", "acme/api"],
  "read_only_repositories": ["acme/docs"]
}
```

`bundle_id` identifies the Bundle, `repositories` holds the write access list, and `read_only_repositories` holds the read-only list. An update answers with the same four fields, showing both lists as they stand after the change, even when the request sent only one list. After `acme/web` is added to the write access list, for example, `repositories` becomes `["acme-labs/*", "acme/api", "acme/web"]` and `read_only_repositories` still shows `["acme/docs"]`.